A brand manager hands a developer a new guideline for campaign imagery: "no one who looks under 25." No checkbox or pattern match can answer that, since someone has to look at the picture and judge. She also tends to send new rules as single sentences in chat.

The Claude Cookbook guide "Content policy enforcement with Claude" covers both cases. It handles rules like this one as LLM assertions, meaning model-judged fields. In the compiled JSON ruleset, LLM-judged booleans that the compiler needed go under `derived_fields`. The model supplies the judgment as a field value, and the model-free rule engine still decides the verdict. The guide also shows how to add a rule from one plain-English sentence. Among the Python notebook's imports is this function:

```python
from pipeline import compile_single_rule
```